**Making stored credentials available to an agent**

For an agent in Claude Managed Agents (beta) to use stored credentials during a session, the request that creates the session names the vaults where those credentials are kept. Vaults are referenced by ID, and since the field is an array of strings, several can be listed. On `POST /v1/sessions` this optional body parameter is called `vault_ids`.

```json
{
  "environment_id": "ENVIRONMENT_ID",
  "agent": "AGENT_ID",
  "vault_ids": ["FIRST_VAULT_ID", "SECOND_VAULT_ID"]
}
```

All IDs here are placeholders.